**Retrospective: our first week with an MCP tunnel in Claude Enterprise**

*Context.* We had to choose between the two ways to deploy MCP tunnels in Claude Enterprise: Docker Compose, which targets a Linux host, and Helm, which targets Kubernetes. Our services already live in a cluster, so we took Helm. Either setup would have included testing a tool call.

*What went well.* We verified the release before installing. Anthropic's release workflow signs the Helm chart and both images, but Helm, Argo CD, and Docker don't check those signatures, so the check falls to the operator. MCP tunnel releases are listed with their versions and digests, and we copied the chart version and the three digests from that listing. We avoided reading them from the registry because older signed releases also pass the signature check.

*What went wrong.* A typo left setup holding the wrong domain. One engineer proposed archiving the tunnel and starting over, which alarmed the rest of us because archiving is permanent. It wasn't needed. When setup stores a wrong domain or a wrong ID, that stored value can be corrected.

*What we learned about repairs.* A flawed setup isn't final. Two repairs exist: running setup again, and revoking a CA (certificate authority) that is unused.

*Actions.*

1. Have a second person read the domain and ID before setup runs.
2. Add the correction of a stored value and both setup repairs to the on-call notes.
3. Repeat signature verification before each install or upgrade, and change no file until the release passes.
4. Check the releases listing for a new `--certificate-identity-regexp` value, which it gives if the signing identity changes.